# With and Without the Knowledge Graph: Step 2 of k12-lesson-plan-creation Compared

The Learning Commons Knowledge Graph is a Claude connector that gives access to academic standards across all 50 states. Anthropic's `k12-lesson-plan-creation` skill (anthropics/k12-teacher-skills on GitHub) works with or without it, but Step 2, "Ground in standards," gives Claude different instructions in each case.

| | Graph connected | Graph not connected |
|---|---|---|
| Basis for the lesson | The calls in the subject's section of `references/learning-commons-kg.md` | Claude's best knowledge |
| Key obligation | Make the calls before drafting | Add a footer to the lesson plan |
| Prohibited | Summarizing the findings in chat | Inventing Knowledge Graph citations, or attributing content to curriculum materials Claude has not seen |

**When the graph is connected.** The skill labels not calling it a critical failure. Claude is to extract only what each call specifies and proceed directly to Step 3, where the lesson is built.

**When it is not connected.** The lesson plan carries this exact footer: "Generated without the Learning Commons Knowledge Graph. Standards and misconceptions reflect general best practice."

**How this affects the quick draft.** A teacher can ask to see a quick draft in chat before any documents are made. The skill requires that draft to be built on Steps 2–3, never instead of them. Claude must run Step 2 in full, making every Knowledge Graph call exactly as written, and complete Step 3 before sketching anything. A draft sketched without Step 2 grounding is a critical failure, the same failure as skipping the graph on the full build. The draft itself is chat text only, and the documents wait until Step 5, once the teacher approves.